**Scenario: filing a receipt from a phone with Claude for Android**

Marco is on a Pro plan that has received file transfers with connectors, a beta feature still rolling out gradually. He has connected his storage app from the connectors directory, and its developer has added file support.

He attaches a photo of a receipt to a chat in Claude for Android. Until the file finishes uploading, he keeps Claude open and stops the screen from turning off, since a phone upload may not finish otherwise. He then writes, "Put this in my Receipts folder." Claude asks for approval, and he checks the file and the app before allowing it. He could equally have named a file that Claude made.

The send fails. Marco opens the storage app before trying again, because a failed or stopped send may still have delivered the file. The receipt is there, so he doesn't repeat the request.

Next he writes, "Get the Q3 report from my Finance folder." Saving follows the permission he set for that connector tool. The report is saved to the chat, where Claude can open it and Marco can open or download it.

Both files passed through Anthropic's servers. Anthropic keeps a temporary encrypted copy of files that are sent, and may keep a temporary copy of some images and videos for safety scanning. If Marco deletes the chat, any scanning copy remains; it is typically deleted within two weeks, unless Anthropic needs it longer for safety or legal reasons.